**How a Skill's document reaches your application**

Agent Skills are folders of instructions, scripts and resources that extend Claude. In the Claude Messages API they run through the code execution tool. Skills can produce Excel, PowerPoint, PDF and Word documents, and they write those files during code execution. The Messages response identifies each created file with a `file_id`. Getting the actual content takes a separate step, and the Files API is required for it.

The identifiers sit inside the code-execution tool result blocks, three levels down. At the top, `response.content` holds items, and the relevant ones have the type `bash_code_execution_tool_result`. Such an item has its own `content`, which should be of type `bash_code_execution_result`. That object in turn has a `content` list of `bash_code_execution_output` blocks, and each of those carries a `file_id`.

With the Anthropic Python SDK, the walk looks like this, where `response` is the return value of `client.messages.create`:

```python
def extract_file_ids(response):
    file_ids = []
    for item in response.content:
        if item.type == "bash_code_execution_tool_result":
            content_item = item.content
            if content_item.type == "bash_code_execution_result":
                for file in content_item.content:
                    file_ids.append(file.file_id)
    return file_ids
```

The Files API also serves the opposite direction. When a Skill needs an existing file to work on, you first upload that file with the Files API and then reference it in the Messages request with a container upload block. Inputs therefore enter through an upload plus a container upload block, and outputs leave through a `file_id` plus a download.